**The `[first-byte] no response headers` log entry**

`[first-byte] no response headers` is the text to search for in Claude Code's debug log to confirm that the first-byte deadline fired. That deadline comes from `CLAUDE_STREAM_FIRST_BYTE_TIMEOUT_MS`, which limits how long the first attempt of a streaming request waits for response headers and requires Claude Code v2.1.307 or later on the developer's machine. An operator of a Claude apps gateway checks for it by having a developer start Claude Code with debug logging and then searching that log.